Beatriz starts a long refactoring job in Claude Code, then has to leave to pick up her kids. She knows the session will pause to ask permission before using some tools, and she wants those requests to reach her phone.

The `--channels` option, introduced in 2.1.80 as a research preview, lets MCP servers push messages into a session. Claude Code 2.1.81 added a permission relay to it: channel servers can forward tool approval prompts to the user's phone. Only servers that declare the permission capability can do so, so Beatriz needs a channel server that declares it.

She should also know about a later change. Version 2.1.83 disabled `AskUserQuestion` and the plan-mode tools whenever `--channels` is active, so those tools are not available in her session while it runs that way.